**How long does a review take in Anthropic's Code Review?**

Anthropic says that most reviews finish in 6 to 10 minutes now that Code Review is generally available to Claude Team and Enterprise organizations. During the research preview that came before, the typical wait was about 20 minutes. That drop is what Anthropic summarizes as roughly a 3x speedup. Note that the 6 to 10 minute range describes most reviews, according to Anthropic, so it is a typical figure and an individual review may fall outside it.